To sign in through a Claude apps gateway that your organization runs, you choose the gateway on the sign-in screen in the chat panel of the Claude Code VS Code extension. The gateway URL needs to be set on your computer first, and the minimum version is Claude Code v2.1.316. Note that the label differs from the feature's name: the button to click reads **Cloud gateway**.